**webapp-testing skill**

The webapp-testing skill is one of the skills in Anthropic's anthropics/skills GitHub repository, defined in `skills/webapp-testing/SKILL.md`. A skill is a folder of instructions, scripts and resources that Claude loads dynamically for a specialized task. This one describes itself as a toolkit for interacting with and testing local web applications using Playwright. Its description lists four supported activities: verifying frontend functionality, debugging UI behavior, capturing browser screenshots and viewing browser logs.